**Q: I'm starting a fresh MCP server and planned to lean on sampling and roots. Still the way to go?**

Not for a new implementation. As of Model Context Protocol (MCP) version `2026-07-28`, both sampling and roots are deprecated, and new implementations should not use them.

You may still see them described, because they do have a delivery path. Sampling and roots requests are sent through `InputRequiredResult`, the result a server returns within a reply when it needs input from the client. Elicitation, where the user is asked for input, uses that same mechanism. Sharing the mechanism doesn't change their status, though: for a server you are building now, leave sampling and roots out of the design.